**Q: I'd love to have Claude Desktop work inside my Docker dev container on our build box, but the container exposes no SSH port. Can someone show me the config?**

Add an entry like this to `~/.ssh/config`, replacing the container `devbox`, its user `dev`, and the machine `build.example.com` with your own:

```text
Host devbox-container
  User dev
  ProxyCommand ssh build.example.com docker exec -i devbox /usr/sbin/sshd -i
```

For each connection, the `ProxyCommand` starts an SSH server in the container. The container needs the OpenSSH server and a host key that persists across image rebuilds, and your `build.example.com` entry can't set `RemoteCommand` or `RequestTTY`.

Run `ssh devbox-container` in a terminal on your computer and fix what it reports until it opens a shell in the container without a prompt. Then enter `devbox-container` in Claude Desktop's **SSH host** field.